**Can Claude in Chrome update opportunities while it logs calls?**

*Sales ops veteran here. Activity logs are half the job. After a call the opportunity usually changes too. Can Claude in Chrome touch those records in the same session?*

Yes. While it is logging call activities in Salesforce, you can ask Claude in Chrome to update opportunity records based on what you learned. That can mean moving the stage, changing the close date, or adding a name to the competitors field. A follow-up prompt can cover all three:

```
For Acme Corp, move the opportunity to "Demo Scheduled" and update the close date to end of Q1. Add Competitor X to the competitors field.
```

Claude makes these edits through your logged-in Salesforce session in Chrome.